An upload keeps failing for the developer of a dental-lab order tracker. She concatenated her certificate authority's key and certificate into one file for convenience, and the Claude Console refuses it.

She is registering a CA certificate on an MCP tunnel, the Claude Platform research-preview feature that routes traffic to MCP servers in a private network. The Console rejects private-key material and any content that isn't a `BEGIN CERTIFICATE` block, and the file must be 8 kB or smaller. She should submit the certificate alone.

With the admin role, she opens the tunnel's detail page, scrolls to **Certificates**, and clicks **Add certificate**. She can pick a `.pem`, `.crt`, or `.cer` file with **Choose file**, drag it onto the text area, or paste the PEM block. A second click on **Add certificate** finishes the job, and the fingerprint and expiry appear in the list.